**Previews missing even though my URL has the parameter**

*I confirmed `event_deltas[]=agent.message` is on my Claude Managed Agents stream. Buffered events show up, previews don't. What else could it be?*

You may be reading a thread that the turn never touched. In a multiagent session, every thread has its own event stream, and with event deltas (beta) a connection previews only the thread it reads. List the threads with `GET /v1/sessions/{session_id}/threads` to find which one ran. In the Python SDK:

```python
for thread in client.beta.sessions.threads.list(session.id):
    print(thread.id, thread.parent_thread_id)
```

The primary thread has a null `parent_thread_id`, and child threads have a non-null one. The session-level stream previews the primary thread only, so open a child's own thread stream to watch that subagent's text.